**Does it cost extra tokens to background a Claude Code session while a dynamic workflow's subagents are still going?**

It can. A running dynamic workflow continues in a background session only when Claude relaunches it there. On relaunch, every workflow subagent that was still running at the moment you backgrounded starts over and spends its tokens a second time.

Claude Code warns you beforehand. If you press `←` or run `/background` while any of those subagents are running, the `Background this session?` dialog tells you how many there are. Choose `Stay` to let them finish first. Background sessions are managed in agent view, opened with `claude agents`, which is in research preview, so its interface and shortcuts may change.